**Reading one Claude Tag channel and its settings**

An organization that wants to see how a particular Slack channel is configured for Claude Tag can read the channel and its settings in one request to the Claude API. The request is a GET on `/v1/organizations/claude_tag/slack_channels/{id}`, with the channel's identifier in place of `{id}`. This operation sits among the organization endpoints, is in beta, and goes by the name Get Slack Channel.